Priya administers a fleet of machines that run Claude Code sessions for her company's platform team. One session recently pulled packages from an old mirror that the team retired, and she wants no session to reach that server again.

Her sessions go through the self-hosted Agent Proxy, an HTTPS proxy that runners (the machines that host sessions) and their sessions connect to. Keeping sessions away from a host takes two things together. First, she keeps the runners under the runner egress rule, the network rule for the runners' outbound traffic. Second, she blocks the mirror at the proxy itself. For that second part she can write a request hook, or she can make sure that no Claude Tag bundle and no directly added connector or domain allows the mirror, wildcards included. If the host were one of GitHub's, she would also check the limits on blocking those hosts.